A developer at a language school serves lesson prompts and reading files from a Model Context Protocol (MCP) server. She would like a prompt's "language" argument to appear as an HTTP header for routing, but she can't find where to declare it.

Under SEP-2243 (created 2026-02-04, for the Streamable HTTP transport) there is no such place. The `x-mcp-header` annotation, which mirrors a parameter into a header, covers tools and does not apply to prompts or resources. `prompts/get` defines its arguments as a simple `{name, description, required}` array with no JSON Schema extensibility. `resources/read` takes only a `uri`, which `Mcp-Name` already exposes.

She can route on `Mcp-Name`, which carries the prompt name or resource URI. Supporting custom headers there would require `inputSchema`-style definitions for resources and prompts, a larger change that the proposal noted only as a potential future extension. The current MCP specification reflects anything adopted since.